An IP paralegal finds three requests waiting on Monday morning. Marketing has proposed a name for a new energy drink. A product manager wants to know whether a name for an app is still available. A partner wants a rough read on whether a client's name could be confused with others before paying for a full search. He wonders whether one tool covers all three.

The `clearance` skill in the IP Counsel plugin (`ip-legal`) of Anthropic's anthropics/claude-for-legal repository is meant for each of these cases. Its stated uses are when a new trademark is proposed, when someone asks whether a mark is available or asks for a knockout search, and when likelihood-of-confusion factors are being assessed ahead of a full professional search. He can run `/ip-legal:clearance` for each request. Each output is a flag list for an attorney and never a finding that the mark is clear.